A plant-identification app prints "data current as of" on its internal usage page and fills the blank with the server's clock. Support staff keep reading the final few hours as a collapse in traffic.

The timestamp to show is `data_refreshed_at`, which the Usage and Cost Analytics API (beta) includes in every response from its usage and cost endpoints. Usage after that moment is missing or only partly counted, so the page can gray out those hours. The label needs careful wording, because the timestamp is no promise about what came before it: earlier usage might be missing or partial too.

The page must also handle an absent value. When no data is available for any part of the requested range, `data_refreshed_at` is `null` and `data` is an empty list, so the code should show "no data available" there and skip date formatting.